**Why a retry on another Claude model costs extra, and how fallback credit removes the cost**

Every model on the Claude API keeps its own prompt cache. A long conversation that one model has cached is unknown to any other model. When a request is refused and your application retries it on a second model, the conversation has to be written into that second model's cache, and a cache write is priced higher than a cache read.

Fallback credit, a beta feature of the Messages API, addresses this. The refusal response includes a token. If the retry carries that token, it is billed as though the conversation had been running on the fallback model all along. Concretely, the portion of the prompt that the first model read from its cache is charged at the read price on the retry. Nothing else is discounted: the refused request and the remaining tokens of the retry are billed in the ordinary way. The same token can also allow the second model to complete an answer that the first model left partly written.

One example shows the scale. Take 100,000 cached tokens and a fallback model with an input price of $5 USD per million tokens. Caching those tokens again costs $0.625 USD with no token, and $0.05 USD when the token is sent. These figures belong to this example only, since the price of a cache read varies from model to model.

To use the feature, send the beta `fallback-credit-2026-07-01` twice: once on the original request and again on the retry.